Two needs lead developers to touch a tool's output after it runs and before Claude reads it: turning on prompt caching for the result by adding `cache_control` metadata, and reshaping the output. On the Claude API, both are served by modifying tool results in the SDK tool runner (beta), the helper that automates the tool-calling loop. The capability depends on the SDK, so a Python or TypeScript application can edit `tool_result` blocks while a C# application currently cannot.